A front-end developer runs the Claude Code CLI in Cursor's built-in terminal. Shift+Enter keeps firing off her unfinished prompts, although it starts a new line for a colleague who uses iTerm2.

Cursor is one of the terminals that need a one-time step. In VS Code, Cursor, Devin Desktop, Alacritty before 0.16, and Zed, she runs this command once in Claude Code:

```
/terminal-setup
```

It writes a Shift+Enter keybinding into the terminal's configuration file, after which Shift+Enter inserts a newline.

Where she runs it matters. She often works inside tmux, but the command should be run directly in the host terminal, not inside tmux or screen, since it needs to write to the host terminal's configuration. When she goes back to working inside tmux, Shift+Enter also requires tmux configuration.